**Am I right that Claude can analyze Perspective AI results while the study is still live, with no export step?**

Yes. While a Perspective AI study runs, Claude can use the connector to check completion and trust scores, pull individual transcripts, search across every conversation, and run aggregate analysis, all without exporting anything. That covers both the close view and the wide view of the AI-moderated interviews: you can ask Claude to bring up what one participant said, or to look for a topic across all the conversations and analyze them together, before the study has finished.